A newly hired endpoint engineer inherits the configuration for his employer's third-party (3P) Claude Desktop deployment. One line sets `organizationPluginsUrl`, and he cannot find that key anywhere in the configuration reference. He suspects a typo, yet his predecessor's notes say it relates to the company's plugins.

The key is real. Claude Desktop v1.25927.0, released on 2026-08-04, deprecated `organizationPluginsUrl` and removed it from the configuration reference, which explains why his search comes up empty. The release noted that the key was still honored, so that version did not break the existing line. It also named the preferred route: organization plugins are better configured with `allowedPluginMarketplaces`. When he next revises the configuration, `allowedPluginMarketplaces` is the key to use for the company's plugins.